A museum's part-time development officer has a new application due and an older one in her files that covers similar ground. She asks whether reusing it is acceptable. The grant-rfp-writer skill in Anthropic's Small Business plugin tells Claude to start from past submissions: pull the closest prior response and adapt it. Its drafting reference says this is how experienced bidders hit volume, and that the reused language has usually already survived an evaluation.

The condition is "Adapt, do not paste." The reference names three reliable failures of copied text: the wrong agency name survives, an outdated number survives, and the requirement the text answered last time is not the one being asked now. The remedy is to read every reused paragraph against the current requirement, so the officer checks the funder name, the figures and the question each paragraph answers.